**I run our Claude org and a separate infra team owns AWS. I'm filing the ticket for a customer-managed key. What do I give them, and what do I ask for in return?**

Setting up a customer-managed encryption key (CMEK) for Claude with AWS KMS passes one value in each direction.

Send the infra team your Anthropic organization ID, the UUID without the `org_` prefix. The person creating the key needs it for the key policy.

Ask for the key ARN back, since the person adding the key in Claude needs it. If the team used the AWS KMS console, they open the new key under **Customer managed keys** and copy its ARN. If they ran `aws kms create-key` in the AWS CLI, the value is `KeyMetadata.Arn` in the output.